`text` and `redacted` are the two block types that a client of Claude Managed Agents (beta) should handle when advice from an advisor model arrives. A model's policy on which one it delivers can change while the API stays the same. Neither type exposes the advisor's thinking, which is never surfaced. `redacted` blocks also travel one way only: a client event containing one is refused with a 400 validation error. Amazon Bedrock offers no advisor models.